**Q: New to this, sorry. In my Python code for Claude Managed Agents I want to start with `if stop_details is None: return False` for "not refused." Is that safe?**

The null check is a good instinct, but the early return is a bug. It's true that every Claude Managed Agents turn that wasn't refused has `stop_details` set to `null`, so you must handle that value before reading `stop_details.type`. The reverse doesn't follow: a `null` doesn't prove that the turn was fine, since `stop_reason.type` can be the only sign of a refusal.

Reorder the checks on the fields from the `session.status_idle` event:

```python
def refused(stop_reason, stop_details):
    if stop_reason["type"] == "refusal":
        return True
    if stop_details is None:
        return False
    return stop_details["type"] == "refusal"
```